**Q: My Claude Code `WorktreeCreate` hook makes a plain folder with no git metadata inside my repo, and Claude Code rejects it with `git resolves its working tree to`. There's no `.git` in there, so what's the objection?**

The location is the problem. A `WorktreeCreate` hook replaces Claude Code's default git logic for creating worktrees, and the directory it makes still goes through Claude Code's git identity check. A directory with no git metadata passes that check only when no git repository contains it.

Inside a repository, git resolves the folder to that repository's checkout, and Claude Code refuses it with the message you saw. Change the hook so it creates its directories outside any git repository, and have it print the new path.